**Starting sandboxes without reviving the old retention**

Some ways of starting sandboxes after a self-hosted Claude Managed Agents restore leave the old workspace retention in effect, even though the files now say `0`. On Docker Compose, `docker compose start` does exactly that. On Kubernetes, `helm rollback` can push the value back up, and scaling the dispatcher up first is also ruled out. The safe commands are `docker compose up --build -d`, or `helm upgrade` for every release of the sandbox chart, repeated with `--force-conflicts` when its only conflict concerns `.spec.replicas`.